**Reviewing a PHP or Go audit loop for the right workspace field**

During code review of a Claude Tag audit, check the value handed from List Slack Workspaces to List Slack Channels. If it starts with `slws_`, it's a bug, because the channel list expects Slack's own workspace ID, such as `T01ABCD2EFG`. PHP code should read `slack.workspaceID`, Go and C# code `Slack.WorkspaceID`, and Java code `slack.workspaceId`. All of these name the field `slack.workspace_id`. The Claude Tag API is a beta available only to Claude Enterprise organizations.